An estimator needs to check each number on a quote against the package the customer sent, and that check is impossible when the intake form does not record where its values came from. A quote built on such unsourced fields is, in the skill's words, "a quote no one can defend." For that reason, the quote-build skill in Anthropic's Claude for Manufacturing plugin has Claude stop and block when the intake form arrives without its `field_sources` field.